**I just cloned claude-quickstarts and want to hack on the computer use demo. What does `./setup.sh` actually do?**

In the Anthropic Computer Use Demo, which is the `computer-use-demo` project in the anthropics/claude-quickstarts GitHub repository, `./setup.sh` is the first command of the development workflow. It does three things: it configures a venv (a Python virtual environment), it installs the development dependencies, and it installs the pre-commit hooks, which are checks that run when you make a Git commit.

```bash
./setup.sh  # configure venv, install development dependencies, and install pre-commit hooks
```

Building the Docker image and starting the container are separate commands that come after it in the workflow.